For the true amount that Claude Code API usage cost, an API customer should consult the Cost page, because the daily dollar figures shown beside Claude Code usage data are only analytics estimates. Those estimates appear as **Spend**, next to per-day **Sessions** and **Active users** counts, **Suggestion accept rate**, and **Lines of code accepted**. The place that gathers all of them is the Claude Console's Claude Code analytics dashboard.